A two-person landscape design studio has won a new customer. The partner who handles paperwork must record the customer, prepare a price offer, bill the job later, and keep an eye on what the studio owes its plant nursery.

If the studio's account is with Qonto, the Qonto plugin from the Claude marketplace lets Claude help at each step. Qonto MCP brings the business account into Claude, and once it is connected, Claude can manage clients, products, and quotes. It can also issue and track client invoices and credit notes.

For bills coming in, Claude can review pending supplier invoices. The partner could therefore ask Claude to add the customer, create a quote, issue the invoice, and show the nursery's pending invoice.